**Q: I set `sshHostSandboxUnavailable` to `refuse` expecting it to cover every remote machine, but it seems to do nothing on a few of them. What am I missing?**

Two kinds of host are exceptions. In Claude Desktop on 3P, this key (since version 6.28899.2) decides whether Code's SSH sessions run when the sandbox cannot start on the host. It has no effect where a host's launcher locates Claude Code. And where a host's own managed settings replace yours, it applies only if the settings on that host turn a sandbox on.

For both cases, the host's settings can require a sandbox. Those settings also apply outside SSH sessions, so consider the other ways Claude Code is used on that host before changing them.